Cmd+Shift+M opens the permission mode menu in the Claude Desktop Code tab on macOS. Cmd+Shift+I opens the model menu, and Cmd+Shift+E opens the effort menu. Once a menu is open, the number keys 1–9 select an item in it. On Windows and Linux, Ctrl takes the place of Cmd. Shift+Tab does not cycle permission modes in Desktop the way it does in the terminal's interactive mode.